Logs from a database-migration copilot on Claude Mythos 5.2 show thinking being discarded in long sessions, but they live in one file while eval scores and token counts live in another. Nobody can say whether the loss does any harm.

The discards come from preserved thinking on the Claude API: when a harness edits earlier turns, the thinking blocks after the edit stop matching their conversation, and `drop_block` drops them. Arm 2 of the three-arm protocol connects the two files. It runs the unchanged harness on the eval's frozen inputs with `drop_block` set in the eval runner's configuration, never in production code, and records `input_transformations` per response.

Each conversation's recorded entries are joined to its eval score and its token usage. Comparing conversations that lost reasoning with those that kept it shows whether the former scored worse or used more tokens, and by how much.